Months after signing a settlement paper promising not to sue, a supplier files suit against a retailer anyway. The retailer's in-house attorney pulls the document and needs to know what would make it an effective defense. The claim-chart skill's element templates, found in the litigation-legal plugin of Anthropic's claude-for-legal repository, give four baseline elements for the defense of release:

1. A valid release agreement.
2. Coverage of the claims at issue.
3. Support by consideration (generally).
4. Execution by a party with authority.

The attorney compares the paper's wording with the claims now pleaded, looks for what was given in exchange, and checks who signed for the supplier. The retailer is raising the defense, so it generally must prove these elements. The list is a baseline, and the jurisdiction's pattern jury instruction or statute controls.